# Questions about coverage of the Compliance API chat endpoints

**Which organizations and content do these endpoints serve?**
They serve Claude Enterprise organizations only. Compliance reviewers use them to retrieve and delete claude.ai chats, file uploads, projects, and project attachments, in support of eDiscovery exports, data loss prevention (DLP) enforcement, and account-deletion responses.

**Do they return Cowork or Claude Code session transcripts?**
Transcripts of sessions in apps like those are covered separately, by session transcript retrieval.

**How does a chat that continues in a cloud session appear?**
Chats in the unified Claude experience are returned like any other chat, so the continuation does not split the chat in two. Claude's work in the session shows up inside message `content`. Each `tool_use` block gives a tool's `name` and `input`, and the `tool_result` block matched by `tool_use_id` gives the output. Connector text kept in a file can appear in a `tool_result` block as well.

**Which key does a caller need?**
A Compliance Access Key (`sk-ant-api01-...`), created in claude.ai, with `read:compliance_user_data`. The `delete:compliance_user_data` scope is required only for the delete endpoints. An Admin API key (`sk-ant-admin01-...`) gets 403 Forbidden.

**Must users be listed before chats can be exported?**
No. List chats (`GET /v1/compliance/apps/chats`) defaults to organization-wide scope, so omitting `user_ids[]` includes all chats that the key covers. Adding `order_by=updated_at` gives the recommended export, in which one paginated loop sees new chats, chats with new messages, and chats deleted in claude.ai. User IDs from List organization users matter only when filtering the chat list, and the other endpoints take resource IDs directly.